**When and where a channel receives permission prompts**

Each time a tool approval dialog appears in Claude Code, a channel server that has opted in to permission relay gets a call carrying four values: the prompt's `request_id`, the `tool_name`, a `description` of the call and an `input_preview` of its arguments. To receive it, the MCP server sets up its handler in the gap between constructing the `Server` and calling `mcp.connect()`. The method being handled is `notifications/claude/channel/permission_request`. This applies to channels, a research preview feature that Team and Enterprise organizations turn on explicitly.